**We'd have to overhaul our whole development process to adopt Claude Code, wouldn't we?**

Not according to Anthropic. The FAQ in its article on agentic coding says Claude Code fits into your existing development workflows through terminal integration, and that you can bring it into current practices gradually. The suggested path starts with specific tasks, with testing and documentation given as examples. From there, a team can expand its use of Claude Code to complete feature development, so adoption happens in stages rather than as a single switch.